**Q: I'm assuming Zoom needs a public HTTPS URL to deliver webhooks to. Correct? My service sits behind a reverse proxy, if that matters.**

Correct, and the proxy does matter. Endpoint reachability is the first check in the webhooks preflight runbook of the Zoom plugin, part of Anthropic's knowledge-work-plugins repository. It asks you to confirm two things: that your public HTTPS endpoint is reachable from Zoom, and that the reverse proxy routes to the correct service path. So in your setup, check both the public address and the path that the proxy forwards to. The runbook's decision tree lists an unreachable endpoint as one of two likely causes when no events are received, the other being a wrong subscription.